**Q: Can every Claude Enterprise org get the combined Chat and Cowork experience, or are some left out?**

Some are left out for now. The unified Claude experience, which merges Chat and Cowork under the setting Chat and Cowork unified, is generally available for Claude Enterprise, but three kinds of organization can't use it yet:

- organizations using zero data retention for Claude Code
- organizations on the HIPAA-ready configuration
- organizations using customer-managed encryption keys

Any one of these is enough to exclude an organization. If yours falls into one of the three groups, it stays on its current configuration instead of moving to the unified experience.